`helm upgrade cma kubernetes/chart` upgrades the sandbox chart of self-hosted Claude Managed Agents on Kubernetes and restarts the dispatcher, the component that manages sandboxes. Wait until the server chart upgrade has succeeded, then run it once per environment, swapping in that environment's Helm release name, namespace and sandbox values file:

```bash
helm upgrade cma kubernetes/chart --namespace cma -f cma-values.yaml --wait
```

One kind of cluster follows different steps, specific to its GKE version: GKE 1.36.3-gke.1767000 or later with sandboxes on the `v1alpha1` API.